**I figured I'd need the facilitator guide open in a second window while I present the AI Fluency pK-12 slides. Is there an easier way?**

A second window isn't necessary. In Claude Academy's "AI Fluency for pK-12: Train the Trainer" course, the deck has speaker notes that you can toggle on. With the notes turned on, the facilitator guide appears right below the slide as you present, showing the key points and the activity setup for that slide. You can do this from the "Deck and facilitator guide" lesson, where the slides and the guide are kept together.